Exhibit labels for a small maritime museum are drafted by a Java utility that calls `claude-opus-5-6`. The request works, but the intern who wrote it expected one string back and can't see where the wording is.

With the Anthropic Java SDK, a Claude response holds its output as content blocks, reached through `message.content()`. The program loops over them and calls `block.text()` on each. Chaining `ifPresent` runs the printing code only when the block is a text block, so any other block is passed over.

```java
Message message = client.messages().create(params);
for (var block : message.content()) {
    block.text().ifPresent(textBlock -> IO.println(textBlock.text()));
}
```

`text()` appears twice for a reason: the first call yields the text block if there is one, and the second, on `textBlock`, gives the words that `IO.println` prints. The Java quickstart setup calls for JDK 25 or later.